**Handoff message to a colleague who will test a new connector (Claude Enterprise, MCP tunnel with OAuth)**

Priya,

The Owner has added the connector for our docs MCP server, which Claude reaches through our MCP tunnel at `https://docs.abc123.tunnel.anthropic.com/mcp`. I'd like you to test it tomorrow.

Please use a laptop that is on the corporate network. Our authorization server (the identity provider that handles OAuth) has its authorization endpoint at `https://sso.example.corp/authorize`. That sign-in URL is called by your browser, so the test only works from a device that can reach it. Claude makes the other calls, such as the one to the token endpoint, and those go to a tunnel hostname. Tunnel hostnames accept connections only from Claude, so don't try to load one in a browser.

There are two checks, and I need a separate result for each:

1. **OAuth sign-in.** In claude.ai, go to your own connector settings and connect the connector from there. This tells us whether sign-in works.
2. **Tools.** Test the tunnel with a tool call. This is how we check the MCP server's tools, in addition to the sign-in.

Report them as two lines, for example "sign-in: pass, tool call: not yet run", so that nobody reads the first result as covering the second.

The network team may ask you what the tunnel needs from them. Point them to the network requirements for Claude Enterprise MCP tunnels, which cover hostnames, ports, and forward proxy settings.

Thanks,
Tomas